A bioinformatics engineer maintains his lab's internal notes on the add-ons that colleagues use with Claude. One of them gives access to human genomic and clinical research data, and he wants the exact names of the tools it supplies so that his notes are accurate.

The add-on is the Helix GenoSphere plugin, and its Claude marketplace listing names five tools:

- `get_variant_frequency`
- `check_gene_availability`
- `get_dataset_overview`
- `search_concepts`
- `get_patient_count`

Beside the names, he can copy the capabilities that the listing describes for the plugin as a whole: querying gene-level carrier counts and pathogenic variants, determining target genes on curated panels, searching standardized vocabularies of conditions, drugs and labs, and obtaining privacy-protected patient counts for any concept. He also notes that the listing calls the plugin read-only and says that no SQL is required.